# How to make a first List Project Tag Keys request with curl

These steps fetch an organization's project tag keys (the names used in a project's `tags`) from the Claude Admin API. The Admin API for project tags is in beta for eligible Claude Enterprise organizations.

**1. Get the right credential.** The endpoint takes an organization-level Admin API key with the `read:project_tags` scope. Store it in the environment variable `ANTHROPIC_API_KEY`.

**2. Send the request.**

```bash
curl https://api.anthropic.com/v1/organizations/apps/project_tag_keys \
    -H 'anthropic-version: 2026-10-21' \
    -H 'anthropic-beta: ce-project-tags-2026-10-09' \
    -H "Authorization: Bearer $ANTHROPIC_API_KEY"
```

The `anthropic-beta: ce-project-tags-2026-10-09` line is required on every call, and omitting it produces a `404`. With curl you write it yourself; the SDKs and the `ant` CLI add it for you.

**3. Know what the defaults gave you.** With no query parameters, the page holds up to 20 tag keys, because `limit` defaults to `20`. Archived keys are absent, because `include_archived` defaults to `false`.

**4. Adjust the query if needed.** The optional `limit` parameter accepts a number from `1` to `1000`, and setting the optional boolean `include_archived` to `true` brings archived keys into the list. This call asks for up to 200 keys, archived ones included:

```bash
curl 'https://api.anthropic.com/v1/organizations/apps/project_tag_keys?limit=200&include_archived=true' \
    -H 'anthropic-version: 2026-10-21' \
    -H 'anthropic-beta: ce-project-tags-2026-10-09' \
    -H "Authorization: Bearer $ANTHROPIC_API_KEY"
```

The URL is quoted so that the shell does not treat `&` as an operator.